A code reviewer wants to know whether an old path through an agent system was really removed or merely hidden. In the as-tool example run of anthropics/single-agent-loop-kit, from 2026-10-09, it was hidden.

The `diagnostics` subagent left the `delegate` list and the router's prompt in the same change that made it a tool. As a result, the old route was already out of the router's sight when v1, the changed variant, was scored. The dispatch code is still on the branch and would still run `diagnostics` if asked. The only thing keeping the old route closed is the list the router is shown. The person running the session chose to leave the branch exactly as it was scored, so the reviewer will find the dispatch code still in place there.